**Writing the aggregation script for a per-case LLM audit of our Claude eval. What structure am I parsing, and how should I summarise it?**

The auditor, one model call per eval case, is asked to return JSON in this shape:

```
{"case_id": "...", "flags": {"ambiguous": {"flagged": bool, "reason": "..."}, ...}, "overall": "ok" | "review" | "broken"}
```

`case_id` identifies the case. `flags` maps each flag name, such as `ambiguous` or `gold_suspect`, to an object with a boolean `flagged` and a `reason` string. `overall` is the verdict for the whole case and takes one of three values: `"ok"`, `"review"` or `"broken"`.

To summarise, cluster the results by flag type. Then surface the top issues, each with example case IDs, so a reader of the report can open those cases and look.